A head of operations at a logistics firm had been asked by her board to find out how other large companies were getting real work done with AI, and she wanted something to read before the next meeting. A colleague pointed her to an Anthropic article called "Building AI agents for the enterprise," published on April 30, 2026. The article is a short introduction, listed at a three-minute read, to a longer guide. Anthropic describes the guide as showing how leading organizations are using agents to transform their work today. It also covers how Claude Cowork, the Anthropic product the article is filed under, brings these capabilities to every team. Both topics matched her brief: what others are doing now, and how the same capabilities reach teams across a company.